A farm equipment dealer offers a troubleshooting chatbot for harvest crews, and its sales lead wants to print an availability promise in the brochure. The company holds reserved Claude API capacity, so the developer is asked which number can be quoted and how firmly.

That reserved capacity is Priority Tier, a legacy service tier whose requests the API prioritizes over all others. Priority Tier targets 99.5 percent uptime, backed by prioritized computational resources. Two qualifiers belong beside the number. It is stated as a target, so the brochure should not present it as a guarantee. It also covers only traffic inside the committed capacity, because requests beyond that fall back automatically to standard tier, which has best-effort availability. The dealer can keep using Priority Tier through its contract end date, but commitments are no longer available for purchase.